**Anthropic's vision coordinates guide on coordinate format**

Anthropic's vision coordinates guide gives two recommendations about locating things in an image with Claude. Ask for pixel coordinates explicitly, and avoid normalized coordinates, meaning values on a 0–1 scale. The reason is that Claude works best with absolute pixel coordinates. The Claude Cookbook zoom tool, which runs on claude-fable-5, follows this advice: the model names the region it wants magnified as pixel positions (x1, y1)–(x2, y2).